**`clear_thinking_20251015` with default settings**

`clear_thinking_20251015` is the thinking-clearing edit of context editing, a beta feature of the Claude API enabled with the flag `context-management-2025-06-27`. On the Sonnet model used in the Claude Cookbook's cost optimization notebook (August 9, 2026), this edit keeps all prior thinking by default. Adding it with only its type and no other settings, as in the Python argument below, therefore leaves the request unchanged on that model.

```python
context_management={"edits": [{"type": "clear_thinking_20251015"}]}
```